Claude Platform's tool use feature connects Claude to external tools and APIs, and it also goes by the name function calling. The functions within Claude's reach have two origins. Some are defined by the developer, such as a custom `get_weather` function. Others are provided by Anthropic, such as the web search tool. Whichever the origin, Claude produces a structured call, which is then run either by the developer's application or by Anthropic.